Minors, job applicants, patients and people in financial distress are the vulnerable groups Claude checks for when finding out whom an AI system touches. Alongside that check come two others: whether outputs act on employees, customers or third parties, and who is harmed, at worst how badly in realistic terms, by a hallucination, false positive or false negative. These make up the intake on affected people in Anthropic's aia-generation skill, which belongs to the claude-for-legal ai-governance-legal plugin.